To have prompts and responses sent to `api.anthropic.com` not stored at rest once the response is returned, apart from legal or misuse exceptions, an organization asks Anthropic for zero data retention (ZDR, the Legacy ZDR arrangement). ZDR is enabled per organization, so a newly created one needs it enabled separately. For the first-party Claude API, the request goes through `https://claude.com/contact-sales` to the Anthropic sales team.